**What is the runner egress rule? Surely runners still need DNS and `api.anthropic.com`?**

*I'm new to self-hosted Claude Code runners and just stood up the Agent Proxy.*

The runner egress rule is the outbound network rule that you apply to runners behind the self-hosted Agent Proxy, which is in public beta. It allows the runner's user to send traffic to one destination: the proxy's address, on the proxy's port. DNS isn't allowed. As a result, calls to the Anthropic API go through the proxy as well, along with the sessions' traffic to allowed hosts.

The runner is configured with an address of the form `https://<proxy-host>:8443`. Since the rule leaves it no DNS, give the runner a hosts entry for the proxy's host.